`maxRetries` in TypeScript and PHP, and its counterparts in the other Claude SDKs, is set on the client to change how often a failed request is retried.

| Language | Setting |
| --- | --- |
| Python | `max_retries` |
| TypeScript, PHP | `maxRetries` |
| Java | `.maxRetries()` |
| C# | `MaxRetries` |
| Go | `option.WithMaxRetries()` |
| Rust | `.max_retries()` |

The default is up to two retries, or three attempts in all. A value of `0` turns retries off.